# Comparison: two files that OpenShell 0.1.2 silently failed to write

Two of the problems reported by the openshell-policy reference in anthropics/claude-quickstarts share a pattern: NVIDIA OpenShell was expected to put a file in a container, the file was missing, and no error appeared. Both were seen on OpenShell 0.1.2 (gateway, supervisor and sandbox images `:0.1.2`) with the docker compute driver and a containerized gateway using mTLS, on Docker Desktop 29.8 on Apple silicon, configured from `stack/openshell/`.

| | OCSF JSON audit log | Policy advisor guide |
|---|---|---|
| Path | `/var/log/openshell-ocsf.*.log` | `/etc/openshell/skills/policy_advisor.md` |
| What was run | Export enabled globally, a sandbox created, a network request made | A sandbox created from a non-root image (user 1000) |
| Workload container | No file | No file |
| Supervisor container | No file | No file |
| Logged | `OCSF JSONL logging toggled`, no error | No error |

The audit log is the JSON export of OpenShell's OCSF events, enabled with `openshell settings set --global --key ocsf_json_enabled --value true`. In that test the supervisor container's user was `65534:65534`, its root filesystem was read-only, and its `/var/log` was root-owned and empty. OpenShell's docs describe a file "written to `/var/log/openshell-ocsf.YYYY-MM-DD.log` inside the sandbox", so the project expected that file on a writable path or, failing that, a startup error stating that export is unavailable.

For the guide, the project points to `install_static_skills()`, which writes beneath `/` of the process that calls it. Under the docker driver the workload has no root rights and no capabilities, so creating `/etc/openshell` was not possible. The project expected the guide and `AGENTS.md` to be present in the workload, for example staged into its filesystem the way the sandbox binary is.